**Q: Claude Code's Explanatory output style is deprecated. Is there anything that brings it back?**

Yes. The Explanatory Output Style plugin recreates it. The plugin lives in the `plugins/explanatory-output-style` folder of Anthropic's GitHub repository `anthropics/claude-plugins-official`, whose `/plugins` directory holds plugins that Anthropic develops and maintains itself. It rebuilds the deprecated Explanatory style as a SessionStart hook, meaning a hook that adds extra context at the start of every session. That context carries the instructions asking Claude to explain its coding choices. Before installing, note the plugin README's warning that the additional instructions and output have a token cost.